**Is there a separate `/create` URL for plugins? I only see one path for both reading and adding them.**

One path serves both operations, and the HTTP method decides which one runs. In the Claude Enterprise Plugins API, `GET /v1/organizations/plugins` lists plugins and requires the `read:plugins` scope, while `POST /v1/organizations/plugins` creates an organization-owned plugin and requires the `write:plugins` scope. A scope is a permission carried by the Enterprise Admin API key that makes the call, so match the key to the job: a reporting script that lists plugins needs `read:plugins`, and a publishing job that uploads them needs `write:plugins`. The API is not available to Claude Platform (Claude Console) organizations or to organizations with HIPAA readiness enabled.